**`/config`, `/doctor` and `/stats` in Claude Code 2.1.6**

`/config`, `/doctor` and `/stats` each gained a feature in Claude Code 2.1.6. `/config` received search for quickly filtering settings. `/doctor` received an Updates section showing the auto-update channel and available npm versions (stable/latest). `/stats` received date range filtering, where pressing `r` cycles between Last 7 days, Last 30 days and All time.